Anthropic's IAM role receives three actions on an AWS KMS key used for Claude customer-managed encryption keys (CMEK), while the customer's account keeps full control. `kms:DescribeKey` is allowed with no condition, in the statement `AllowAnthropicCMEKDescribe`. `kms:Encrypt` and `kms:Decrypt` are allowed only under a condition on the Anthropic organization ID, in `AllowAnthropicCMEKCrypto`. Full control, `kms:*`, goes to `arn:aws:iam::<AWS_ACCOUNT_ID>:root` in `AccountRootAdmin`. All three statements have the effect Allow and `"Resource": "*"`, and together they form the CMEK key policy, whose Version is `2012-10-17`. The unconditional grant reads:

```json
{
  "Sid": "AllowAnthropicCMEKDescribe",
  "Effect": "Allow",
  "Principal": {
    "AWS": "arn:aws:iam::915198916910:role/anthropic-cmek-client-us"
  },
  "Action": "kms:DescribeKey",
  "Resource": "*"
}
```